**Where Cowork tasks execute**

*Cowork only ever runs on the employee's own laptop, right?*

Not only there. For Team and Enterprise organizations whose members see Chat and Cowork as separate options, a Cowork session can run in either of two places.

A **local session** is the kind you're thinking of: Claude's work runs on the user's computer, and code runs inside an isolated virtual machine.

A **session in the cloud** runs the task on Anthropic's infrastructure instead of the member's own machine. Cloud sessions have their own switch, **Cowork in the cloud**, in **Organization settings > Cowork**. It is on by default on Team plans and off by default on Enterprise plans.